Campaign Monitor, a marketing platform with a plugin in the Claude marketplace, is connected to Claude in two steps. First, an administrator enables the connection under Settings > API & Integrations. After that, the user signs in on Campaign Monitor's own sign-in page. Once connected, the user can check performance, understand their audience and draft campaigns in plain language.